A conference organizer approved a speaker card last month and now needs the file again. He asks whether producing it a second time might shift the layout or change how it looks, since the sponsor signed off on that exact version.

According to Orshot's listing in the Claude marketplace, its rendering is deterministic template rendering. In the listing's words, "your template plus your data produces the same output every time." Deterministic here means that the result is fixed by the inputs.

The claim has two conditions, the template and the data. If the organizer asks Claude to render through the Orshot connector with the same speaker card template and the same speaker details, Orshot says the output will match the earlier one. The promise does not cover an edited template or changed data.